An exemption from CCPA under § 1798.145(e) does not leave GLBA-covered data unregulated. A Data Processing Agreement in that position remains bound by GLBA's restrictions, because the exemption shifts which framework governs rather than removing one. More generally, a federal sectoral regime usually provides the controlling substantive restriction instead of serving merely as a way out of a state consumer privacy law. This reasoning is taught by dpa-review, the privacy-legal plugin skill that Anthropic keeps in its claude-for-legal repository.